# Troubleshooting the Python MCP client project

These entries apply to the Python chatbot client for the Model Context Protocol (MCP) built in "Build an MCP client" (docs version 2026-07-28).

**The project does not run on my machine.** Compare the machine against the requirements first. The operating system can be macOS, Windows, or Linux. Python must be 3.11 or higher, `uv` should be the latest version, and the Python MCP SDK must be 2.4.0 or higher.

**I am on Windows and copied the macOS commands.** Four commands are the same everywhere: `uv init mcp-client`, `cd mcp-client`, `uv venv`, and `uv add mcp anthropic python-dotenv`. Two are platform-specific. Where macOS and Linux use `source .venv/bin/activate`, Windows uses `.venv\Scripts\activate`. Where they use `touch client.py`, Windows uses `new-item client.py`.

**I cannot tell where a name is imported from.** The names come from two packages. `mcp` provides `Client`, `MCPError`, and `StdioServerParameters`, while `mcp_types` holds the protocol's types:

```python
from mcp import Client, MCPError, StdioServerParameters
from mcp_types import CallToolResult, EmbeddedResource, ImageContent, Implementation, TextContent, TextResourceContents
```

**The `uv add` command does not mention `mcp_types`.** That is expected, since `mcp_types` is installed along with `mcp`.

**A tool that the server added later is not available.** The tutorial's client fills its tool list once, while it connects:

```python
response = await self.client.list_tools()
self.tools = [
    {"name": tool.name, "description": tool.description, "input_schema": tool.input_schema}
    for tool in response.tools
]
```

Each tool is stored as a dictionary of its name, description, and input schema. This client does not follow later changes to the server's tools, so `self.tools` reflects only the moment of connection.